**Review comments: draft plan for PingOne SSO in a Claude Console organization**

A colleague drafted a plan for single sign-on (SSO) between PingOne and a Claude Console organization. Each excerpt is followed by the reviewer's comment.

> "Someone with the Owner role will run the Claude side."

Owner and Primary Owner are the required roles on Team and Enterprise plans. A Console organization requires the Admin role. The plan should also name a person with PingOne Environment Admin access.

> "Prerequisite: PingOne is running."

Two items are missing. The Console organization needs a parent organization, and the domain must be verified in Claude's Identity and access settings.

> "Open a Support ticket to request the ACS URL and Entity ID."

Remove this step. Those values, along with the SCIM credentials, appear in the WorkOS setup flow, the SSO setup flow inside the Identity and access settings.

> "Start at claude.ai/admin-settings/identity."

That address serves Team and Enterprise plans. Console organizations begin at platform.claude.com/settings/identity, and the flow should remain open beside the PingOne admin console throughout.

> "Enable SCIM provisioning."

Confirm eligibility first, since SCIM is limited to Enterprise plans and eligible Console organizations. If it applies, map `emails[primary].value` to the PingOne Email Address attribute, matching the attribute used in SAML.

> "Finish after the attribute mappings."

One step remains. Under Populations, assign the user population that should access Claude, enable the application, and click "Save."